**Our Conditional Access rules block device-code sign-in, and "Allow public client flows" is off on our app registration. A colleague says that rules out Entra sign-in to Foundry in Claude Desktop on 3P. True?**

Your colleague is describing only the device-code flow. Set `inferenceFoundryAuthFlow` to `browser`, and Claude Desktop on 3P signs users in to Microsoft Foundry through the system browser. This flow works with **Allow public client flows** disabled, and Conditional Access policies that block device-code sign-in do not affect it.

The Entra ID app registration needs this address registered under **Mobile and desktop applications**:

```
http://127.0.0.1/callback
```

On its own, the browser flow can't satisfy policies that require a compliant or managed device or token protection. The `broker` flow can.